`created_by` is a field of the `APIKey` object returned by Retrieve API Key (`GET /v1/organizations/api_keys/{api_key_id}`) in Anthropic's Admin API, an endpoint that requires an Admin API key. In the example response it is a nested object, not a plain string, and it has two members, `id` and `type`. The sample points to a user:

```json
"created_by": {
  "id": "user_01WxYzAbCdEfGhJkMnPqRsTu",
  "type": "user"
}
```